Before approving dependency upgrades across a pharmacy-inventory vendor's repositories, the platform lead needs to know exactly which library releases change the responses for Claude's uploaded instruction folders.

For the Claude Skills API, which manages Agent Skills, the boundary is the release at which the SDK's beta namespace, `client.beta.skills`, stops sending the `skills-2025-10-02` header:

| SDK | First release without the header |
| --- | --- |
| Python | 1.2.0 |
| TypeScript | 0.122.0 |
| Go | 1.68.0 |
| Java | 2.59.0 |
| PHP | 0.45.0 |
| Ruby | 1.67.0 |
| C# | 12.44.0 |

From these releases onward, `client.beta.skills` (C# and Go: `client.Beta.Skills`; Java: `client.beta().skills()`; PHP: `$client->beta->skills`) returns the same shapes as `client.skills`. A repository that crosses one of these lines gets `display_name` and `latest_version_id` in place of `display_title` and `latest_version`, even though its calls look unchanged.